**Q: Apart from the accounting workflows, does the TRES Finance plugin for Claude Code have any housekeeping tools? I'd like to check a bulk upload file, and maybe tell the authors when something's off.**

It has utility skills for both needs, plus one for settings. To check a bulk upload file, use `tres-upload-tx-header-validation`, which validates the headers of bulk transaction CSV files. For feedback on the plugin, `tres-request-skill-update` submits it via MCP (Model Context Protocol). The third, `tres-settings-management`, manages organization and platform settings, also via MCP. All three are among the 20 skills in the plugin's `skills/` folder.